**To block all delegation, do I disable `subagents` or `subagents.inline_agents`? The agent has an advisor model and has never had subagents.**

Disable `subagents`. When you move a Claude Managed Agents agent like this from `coordinator` to `multiagent_20261001`, that setting keeps delegation off:

```json
{
  "multiagent": {
    "type": "multiagent_20261001",
    "subagents": { "type": "disabled" },
    "advisor": { "type": "enabled", "model": "claude-opus-5-6" }
  }
}
```

The `inline_agents` setting is narrower: it governs whether the agent can define subagents itself. A request that disables it and lists no agents fails with a 400 error, and that is your agent's situation.

The block above leaves out `workflows`, so the agent can still start workflow runs. Add `"workflows": {"type": "disabled"}` if it should do all the work itself. Multiagent orchestration is in beta, and Amazon Bedrock offers neither this type nor advisor models.